**xlsx-author's ban on hardcodes in calculation cells**

The xlsx-author skill, part of the earnings-reviewer plugin in Anthropic's financial-services repository, states the rule "No hardcodes in calc cells." Every calculation cell in the workbook must be a formula, and every input must live on an Inputs tab. Its example follows the rule: revenue of `1_250_000_000` sits in cell C2 of the Inputs sheet, while the DCF sheet refers to it through the formula `=Inputs!C2*(1+Inputs!C3)`.